**Why the number exceeds a tally of your own content**

Adding up only your messages and your custom tools misses part of a request in which slow calls report later. The Claude API inserts short text of its own into running and late results, and that text is counted. So is the wait tool, which Claude calls to pause for a result. After a compaction summary, a call that Claude still receives is counted as well. To get a figure with all three, send the async tools request to token counting, which follows the rules of a Messages request.